**Pointing an MCP tunnel subdomain at your own server**

To expose one of your MCP servers through a Claude Platform MCP tunnel (a research preview feature) deployed with Docker Compose, pair a subdomain with that server's URL in the proxy's configuration file, `config/mcp-proxy.yaml`. Write each pairing as a single `subdomain: URL` line in a flat map; list syntax is the wrong shape. The reference config starts with one pairing, which sends `echo` to the sample server and which you can keep or swap out. These lines belong under the `routes` key:

```yaml
routes:
  echo: http://hello-mcp:9000
```